**`tests/register.test.ts` in agents-md: telemetry at session start**

`tests/register.test.ts`, the test file of Claude Code's agents-md mod (the plugin that loads `AGENTS.md`), also checks what happens with `$.telemetry` when a session starts. `$.telemetry` is the noun, or engine interface, that belongs to the telemetry plugin. Where a test seats a provider for that noun, the start hands it only the mode row, which the mod logs as `agents_md_mode`. Where no provider is seated, the start goes on untouched.